A code reviewer at a recruiting startup asks how their app can tell that a request arriving back from Zoom belongs to a sign-in the app itself started. The Express.js OAuth example in the Zoom plugin's authentication guide, part of Anthropic's knowledge-work-plugins repository, handles this with the `state` parameter, a random string used for CSRF protection. The app saves it as `req.session.oauthState` when it sends the user to Zoom. When Zoom redirects back, the `/auth/zoom/callback` route runs the comparison first:

```javascript
app.get('/auth/zoom/callback', async (req, res) => {
  const { code, state } = req.query;

  // Verify state
  if (state !== req.session.oauthState) {
    return res.status(400).send('Invalid state');
  }
  // ...exchange the code
});
```

A mismatch ends the request with HTTP 400 and the text "Invalid state". The authorization code is exchanged for tokens only after the two values agree.